A travel planning assistant built in late 2024 gave Claude tools for flight and hotel search. Its developer also wanted to write the opening words of each reply so that Claude would continue from them, but left that out of tool-enabled requests and trimmed replies afterward with string edits.

Supplying the start of Claude's reply is called prefilling. On January 15, 2025, the Claude API added the ability to prefill Claude's response when using tools, so from that release the two techniques could be combined. For the travel assistant, the change meant that a request offering the search tools could also carry the first words of Claude's response. That put the reply's opening into the request itself instead of into cleanup code.